A museum's digital team has an agent that checks hundreds of catalog entries in parallel. They want control over how the job proceeds: a review step, tolerance for failures, correct dates and a cutoff. The developer assumes she must write orchestration code for all of it.

With dynamic workflows in Claude Managed Agents (beta), the agent writes the workflow that a run of many agents follows, and it works from what its prompt says. The system prompt can therefore shape the run. She adds lines where the job calls for them, worded for her domain:

```text
In a run, have a second agent review every entry.
One agent failing must not fail the run. List an entry whose agent failed as not covered.
Take the current time inside the workflow and give the date and time to every agent.
Give the run a one-hour time limit.
```

Those four lines cover a review pass, failure handling, the date and time, and a time limit.